Skipping the thinking Claude does up front is possible on Claude Sonnet 5.5, but a model that doesn't accept the option responds with a 400 error. On a model that does accept it, a request can still be turned away for a different reason, and a disallowed effort level is one. The option is sent as `thinking: {type: "between_tools"}`, and the Models API shows each model's support in `thinking.types.between_tools.supported`.